Handling legal work without moving between applications is the aim of one plugin on the Claude marketplace. Inside Claude, its users can search their contract repository, create agreements, manage legal requests, and take action on legal work. The plugin is LinkSquares, whose listing describes it as bringing contract lifecycle management and contract intelligence into Claude.